# Three pitfalls when running tools over a message thread

In the Anthropic Python SDK, a message thread (beta) stores a conversation on the server. `thread.send()` adds a turn, and `thread.tool_runner()` runs the tool loop over the same thread.

```python
thread = client.beta.messages.thread(
    model="claude-sonnet-5-6",
    max_tokens=1024,
    system="You are a support agent for Acme.",
)
thread.send({"role": "user", "content": "My order #4821 hasn't arrived."})
```

**Pitfall 1: credentials passed on one call.** A tool runner sends tool results without an earlier call's arguments. Anyone who uses a runner, or might resume a reply by hand, should put credentials and MCP servers on the thread or runner. For `thread.tool_runner()` specifically, MCP servers belong on the thread, and its request options need to be supplied on every call to it.

**Pitfall 2: changing stale arguments through `set_messages_params()`.** With `resumption` enabled, a call whose reply stopped early hands its arguments on to the resume. `set_messages_params()` fails to replace them if a value was edited in place or if the thread's own value was given. Use `thread.update()` for this, even when a runner is driving the loop.

**Pitfall 3: assuming that `break` prevents tools from running.** A runner that resumes a turn also executes that turn's earlier tool calls. They are absent from the message it yields, and a `break` does not stop them. The exception is any call that was in the `deferred_tool_calls` of an earlier runner on the same thread when you left that loop early. For control over which calls execute, complete the turn with `send()` and answer the calls in `thread.messages` directly.